To automate the loop of writing code, creating tests and fixing errors, engineers at Ramp needed an AI assistant that could exchange data with their testing frameworks. They get this by piping inputs and outputs through the command line, using extensions that Ramp built. Anthropic's customer story explains that this works because the assistant, Claude Code, runs from the terminal and handles standard input/output streams like a traditional developer tool.